Nine read-only skills for Instagram reporting and experiments are packaged together in one Claude marketplace plugin. Their input is either an authorized export or data the user's host already has available, and their subject is Instagram Insights analytics for professional accounts. The plugin that bundles these nine skills is listed as Instagram Insights – Automations.app.